**Q: How does Smartsheet know whether its engineers' Claude usage turns into real work?**

Smartsheet built dedicated reporting that connects token consumption to engineering output. Drew Garner, the company's SVP of AI & Data Platform, described it this way: "We built dedicated reporting that links token usage to code written, PRs merged, and code deployed—the full cycle." PRs are pull requests, so the reporting follows work from writing through merging to deployment.

Garner said this reporting is how Smartsheet surfaces the patterns that are working and shares them across the organization. His broader point was that the company did more than deploy an AI tool.